A developer automating a desktop accounting package adds keyboard input to his driver. The program now fails with a configuration error at construction, before any request reaches Claude.

The SDK does this on purpose. In the Claude Python and TypeScript SDKs, `BetaAbstractComputerToolset20260801` is the beta class for the computer use tool. When a subclass implements `type`, `key`, or `hold_key`, its constructor insists on one of two things: a `confirm` callable, which approves or refuses calls, or `configs` that turn those tools off. Overriding `execute` triggers the same rule, because such a class is counted as implementing all three.

He needs typing, so he passes `confirm`. In this Python snippet, `MyDesktop` is his subclass, `display` is his desktop wrapper, and `ask_user()` is his own function that asks a person:

```python
desktop = MyDesktop(
    display,
    confirm=lambda context: ask_user(f'Allow the "{context.member}" tool?'),
)
```